**Making a plugin eval suite finish sooner**

By default, `claude plugin eval` in Claude Code (v2.1.269 or later) executes one agent run at a time as it scores a plugin's test cases. Running several in parallel, up to a maximum of 8, cuts the elapsed time without changing the order in which case results appear. The gain has a limit: parallel runs share the account's rate limit, so throughput never exceeds it. The option that controls this is `-j`, also written `--concurrency <n>`.